**Claude made my portfolio page. I thought I'd now have to copy the code out and host it myself. True?**

**Answer:** Not necessarily. Claude can connect to Netlify through your Netlify connector, take the code of your artifact (the HTML page it built for you), and deploy it as a live website. No coding is required on your end. In one message you can ask for the new site project, the deployment, the link and update instructions:

```
Use my Netlify connector to create a new site project and deploy the code from
my portfolio artifact as a live website. Give me the URL once it's live, and
explain how I can update the site later.
```

Claude can explain the update process so you can make changes afterward.